**Chat and Chat + Claude Code: legacy Enterprise seat types**

Chat and Chat + Claude Code are legacy seat types on Claude Enterprise and are no longer available for new Enterprise contracts. A recently signed contract uses the single Enterprise seat, which includes Claude Code access for all members. The two older types remain at organizations provisioned with them before the transition. HIPAA-ready Enterprise organizations are an exception: they are provisioned with separate Chat and Chat + Claude Code seats and aren't eligible for the single seat.